**Collecting the values to send to Google Cloud**

Owen, a Claude Tag admin at a marketing agency, gets a message from the contractor who runs the agency's Google Cloud project: "Send me what the identity provider should trust." He needs to find those values without finishing the connection prematurely.

On the **Federated agent access** page, in **Cloud roles**, he clicks **Connect a Google Cloud identity**. From the **Set the workload identity provider to accept these values** card, he copies the **Issuer** and **Subject prefix** rows. He skips **JWKS URL**, because Google reads the keys from the issuer. The card also shows a **Tenant ID for tokens** row with his organization ID and an **Attribute condition** row holding the prefix form of the condition.

Then he clicks **Cancel**. The identity is connected only after Google Cloud is set up.